**What a `tdst_...` ID identifies**

An ID of the form `tdst_...` identifies an OpenTelemetry destination that an organization has registered with the Claude API. It appears as `id` next to `type: "telemetry_destination"`, two timestamps (`created_at` and `updated_at`), the recent delivery results in `delivery_health`, and the fields `endpoint_url`, `header_names`, `state`, `traces` and `workspaces`. A `display_name` is included too and holds null if nobody named the destination. Together these fields form the `TelemetryDestination` object, which comes back from `POST /v1/organizations/telemetry_destinations`.